**Finding the Video SDK key for a Unity project**

For server use, a Unity integration with the Zoom Video SDK relies on a Video SDK credential pair. A developer finds the key by opening Zoom Marketplace, going to the Video SDK app, and looking under App Credentials. The Zoom Plugin for Claude, kept in the GitHub repository anthropics/knowledge-work-plugins, marks this value as required in its Unity reference and names the environment variable `ZOOM_VIDEO_SDK_KEY`.